Removing a map, layer, feature or form in GIS Cloud corresponds to the tools `delete_map`, `delete_layer`, `delete_feature` and `delete_form`. Tables, table rows, bookmarks and files are covered by `delete_table`, `delete_table_row`, `delete_bookmark` and `delete_file`. Claude reaches these eight tools through the GIS Cloud MCP server, and GIS Cloud's Claude marketplace page says that destructive actions are clearly flagged and need the user's approval like any other write.